**One cost limit for the main model and its helpers**

Where a Claude workload delegates to subagents, the cost limit per task is checked against the complete setup and not against either part alone. That matters because the subagents' model and effort level are varied independently, using the same method applied to the main model. A candidate is thus a main-model choice plus a subagent choice, costed as one configuration. In a measured latency search on an eval, the subagent settings are described as a separate axis.